# How to move a Claude Managed Agents agent to a new model in Python

Claude Managed Agents (beta, header `managed-agents-2026-04-01`) stores an agent's model in the `model` field of its agent definition. Switching models means updating that field, and a few related changes belong in the same request.

**1. Build the model object.** Send `model` as an object containing the new model's ID together with every setting you decided on, such as `effort` for the effort level and `inference_geo` for pinning where inference runs. If the agent runs in fast mode and the new model supports it, add `speed` with the value `"fast"` to keep it.

**2. Check the advisor.** An advisor is a second model that the agent consults. Once the update is applied, the agent's model and the advisor's model have to be a valid pair, and the API answers with a 400 error when they are not. An advisor that no longer pairs needs a new model of its own, sent in this same update. Prompt changes go in with it too.

**3. Send the update.** With the Python SDK, pass the ID and version of the agent you retrieved:

```python
updated_agent = client.beta.agents.update(
    agent.id,
    version=agent.version,
    model={
        "id": "claude-opus-5-6",
        "effort": "medium",
        "inference_geo": "us",
    },
)

print(updated_agent.model)
```

The printed value is the model configuration that the agent now holds. Adjust or drop `effort` and `inference_geo` to suit your own choices.

**4. Follow the references.** The update produces a new agent version, but version pins, scheduled deployments and other agents that list this agent stay on the old one. Move each of them forward. Any agent you update while doing so also receives a new version, so repeat the search for whatever refers to that agent.